Millions of US court opinions from CourtListener, together with its PACER dockets, judge profiles, oral arguments and citation data, are reachable in Claude through the Free Law Project MCP connector. A researcher working with primary law who wants to verify quoted language, find citing authorities, check treatment status, or look up cases by citation or concept is served by a different connector, Descrybe. Anthropic introduced both in "Claude for the legal industry," where MCP connectors are the integrations that let Claude interact with legal software.